An engineer facing a cloud bill that rose unexpectedly needs to know which lines went up, what caused the increase, and which team should act on it. Claude Cowork can produce a report covering all three points. Claude Academy presents this as a 10-minute Engineering workflow under the title "Find the cloud cost anomaly."